Two imprints of a record label have separate logins to the same royalty-reporting server, which their agent reaches over MCP. The developer saves the first login without trouble. Saving the second returns a 409, even though the secret and the display name are different.

In Claude Managed Agents, a vault (the credential store) identifies each credential by a key, and that key must be unique among the vault's active credentials. For an MCP credential the key is `mcp_server_url`. For an environment-variable credential it is `secret_name`. Both logins point to one URL, so the second is a duplicate.

Uniqueness is checked per vault, so the developer can keep each imprint's login in its own vault and pass the right one in `vault_ids` when creating a session. If the second login was meant to replace the first, archiving the first credential frees the key.